# How to read a failed MCP tunnel setup log on Helm or Docker Compose

These steps apply to MCP tunnels in Claude Enterprise. For a research preview tunnel, they apply only on release 3.0.0 or later.

1. **Find the cause.** A failing setup component logs `init failed` together with the cause. On Helm, with the install name `mcp-tunnel`, read the log this way:

   ```bash
   kubectl -n mcp-tunnel logs job/mcp-tunnel-setup
   ```

   An install with another name uses that name in place of `mcp-tunnel`.

2. **Translate names on Docker Compose.** The log speaks in the Helm chart's terms. `tunnel.id` corresponds to `TUNNEL_ID` in `.env`, `tunnel.domain` corresponds to `TUNNEL_DOMAIN`, and each key of the `mcp-tunnel` Secret is a file in `data/`.

3. **Have an Owner open the tunnel's page** from **Organization settings > Tunnels** in claude.ai. Several errors are settled by comparing your values against that page.

4. **Match the message.**
   - For `Each tunnel has its own domain`, compare both the tunnel ID and the domain, and correct whichever is wrong. When both match, setup stored a wrong value, and that stored domain or ID needs correcting.
   - For 404 `Tunnel not found`, a differing ID is yours to correct. A matching ID means the setup token belongs to another tunnel, so run setup with a new token.
   - For a 404 with different text, switch to images that passed release verification, and confirm that any forward proxy passes the `anthropic-beta` header.
   - For 400 `maximum of 2 non-archived certificates`, revoke an unused certificate with an Owner. First confirm that no install uses that certificate authority (CA), because installs on a revoked CA fail requests at once, until an Owner adds it back or you replace it.

5. **Run setup again** after correcting the cause, unless the fix names another step.